Workspace membership of the federation rule's service account is what the Tunnels API authorizes against on Claude Platform, where MCP tunnels are in research preview. For a Helm install with programmatic access, this adds a step when the tunnel belongs to any workspace other than the organization's default: the service account behind the Workload Identity Federation rule has to be added to that workspace as well.